A support-desk integration at a travel company stores channel IDs copied from Slack, the kind that start with `C`. Its developer uses such an ID successfully as a `slack_channel_id` query parameter, then finds a field of the same name in a response holding a value that starts with `slch_`.

In the Claude Tag API, the beta API that manages Claude Tag in Slack for Claude Enterprise organizations only, `slack_channel_id` and `slack_workspace_id` each mean two things:

* **In a query parameter**, the value is Slack's own ID.
* **In a request body or a response**, the value is the `id` that the Claude Tag API issues.

Within a body or response, Slack's own IDs are always under `slack`, as `slack.channel_id` and `slack.workspace_id`. To match a response against his stored IDs, he compares `slack.channel_id`. When a body takes `slack_channel_id`, he sends the `slch_` value.